**Design note: cost, quality and scale in a Claude knowledge graph pipeline**

This note records four choices in the Claude Cookbook guide "Knowledge graph construction with Claude" (March 23, 2026), a Python notebook that turns unstructured text into entity nodes and relation edges.

**Two models, split by task.**

```python
EXTRACTION_MODEL = "claude-haiku-5-5"
SYNTHESIS_MODEL = "claude-sonnet-5-5"
```

Extraction is high in volume and constrained by a schema, so speed and cost outweigh nuance, and the job goes to `claude-haiku-5-5`. Entity resolution (merging the different names of one entity) and summarization require the model to weigh evidence that conflicts across documents, and these go to `claude-sonnet-5-5`.

**Quality is measured.** Extraction output is scored with precision and recall against a gold set, meaning a reference list of correct answers. The guide pairs this measurement with reasoning about the cost/quality tradeoff between Haiku and Sonnet.

**A small, deliberately overlapping corpus.** The inputs are six summaries from the Wikipedia REST API: Apollo program, Apollo 11, Neil Armstrong, Saturn V, Buzz Aldrin and Kennedy Space Center. Summaries were chosen over full articles to hold token costs down. The topic was chosen because the texts share entities but name them slightly differently, which exercises entity resolution. A production pipeline would split full documents into chunks, and the extraction logic would be identical.

**No database at first.** Everything runs in memory, and the setup imports networkx as `nx`. Moving to persistent storage doesn't require a new method, because the techniques carry over directly to Neo4j, Neptune or a Postgres adjacency table once scale demands it.